**One-shot versus multi-shot: how many examples go in a Claude prompt**

One-shot prompting provides Claude with a single example, and the job of that example is to establish the pattern. Multi-shot prompting provides multiple examples, which lets the prompt cover different scenarios. In both cases an example is a sample input paired with the desired output. A sentiment prompt containing only "Great game tonight!" → "Positive" is one-shot. Adding a second pair, such as a sarcastic tweet labeled "Negative", makes the prompt multi-shot.